`provider_not_allowed`, `grant_required` and `organization_not_eligible` are error codes that the Admin API can place in `error.details.error_code` when registering a Google Cloud bucket for Enterprise Frontier Safeguards (beta) customer-owned storage fails.

- `provider_not_allowed`: customer-owned storage on Google Cloud Storage isn't available for your organization, so contact your Anthropic account team.
- `grant_required`: Anthropic hasn't approved your organization to use customer-owned storage.
- `organization_not_eligible`: Anthropic doesn't offer customer-owned storage to your organization, and the `message` gives the reason or directs you to the account team.